**Q: Where does the Chat SDK × Claude Managed Agents quickstart keep its chat history? I can't find a database in it.**

The server of this quickstart (`managed-agents/chat-sdk` in anthropics/claude-quickstarts) stores nothing, because Claude Managed Agents sessions hold the state. The conversation ID used by `useChat` on the chat page is itself a Managed Agents session ID. The sidebar of conversations is the sessions API, and when you look at a transcript, it is replayed from that session's event log. Compaction and prompt caching also happen inside the session, so the app's server does neither.